**Q: I've built upload pipelines before. Presumably the social-content-engine skill waits for image uploads to finish before it generates in Canva?**

It does wait in the skill's worked example, which belongs to Anthropic's small-business plugin. Canva generation starts only after two conditions are met: every image upload has polled to success, and each asset ID has been recorded.

The case shown is the Jul 15 proof post for Okonkwo Mechanical, the sample HVAC company. That post uses a before-and-after template with two image slots, `Before_Image` and `After_Image`. After the owner supplies both photos, both uploads poll to success, both asset IDs are recorded, "and only then does generation start."